A low-effort Claude candidate can look too expensive to test when its cost is computed from token counts that the incumbent (the current passing setting) produced at higher effort. The inflation is about the size of the effort ratio, and it reached 2.8× in a measured case where the corrected figure flipped the candidate to cheaper than the incumbent. The fix in a model × effort cost search is to multiply the tier's token prices by a profile measured at the same effort as the candidate, known as projecting from effort-matched billing texture.